Code that sorts claude.ai security controls into buckets needs four branches, because a simple pass-or-fail split misses two outcomes. Besides `passed` and `failed`, a control can be `not_attested`, when it is a manual control that nobody's attestation currently covers, or `descriptive`, when it is left unrated. No control holds two of these at once. Together, the four values make up the complete set of results in Security posture, the page that measures Claude settings against Anthropic's recommended controls.